**Adding one instruction to all subagents in a non-interactive Claude Code run**

In a non-interactive Claude Code run, you can attach the same text to the tail of each subagent's system prompt, including the prompts of nested subagents. Forked subagents don't get it, because a fork runs on the conversation's existing prompt. On Claude Code v2.1.205 or newer, the flag that does this is `--append-subagent-system-prompt`:

```bash
claude -p --append-subagent-system-prompt "Cite file paths in findings." "Review my changes"
```